**All requests or none: planning fallback before the first turn**

If you want another model to be able to answer within a Claude API message thread (beta), decide before sending the create request, the one that starts the thread. Server-side fallback is supported with threads on the Claude API, through the `fallbacks` parameter. You are free to edit that parameter's value between turns, but not to switch between sending it and leaving it out. A continue request that makes that switch, in either direction, is rejected with HTTP 400 and the code `thread_fingerprint_mismatch`.